Overnight, an e-learning company grades thousands of submissions with batch processing. By day, its tutoring agent on `claude-haiku-5-5` keeps talking to a student while a slow plagiarism comparison runs. An engineer proposes one shared code path for both jobs, with compaction on demand for long sessions.

The daytime behavior comes from async tools on the Claude Messages API (Claude Opus 4.8 and newer), in which a slow call gets a `tool_result` with `status: "running"` first and its outcome later. Async tools aren't available with batch processing or with compaction on demand. The overnight job therefore needs ordinary tool results, and the tutoring conversations can't combine async calls with compaction on demand. Five more features have limits when used alongside async tools: the `thread` field, server tools, the MCP connector, programmatic tool calling and server-side fallback. The engineer should check each before sharing the code.